"Claude Science AMA: How to accelerate scientific discovery" is a webinar that Anthropic offers on demand. It concerns Claude Science, the company's AI workbench for scientific research. In the session, the product team gives live demos and holds an open Q&A on how to accelerate scientific discovery. The featured speakers from Anthropic are Alexander Tarashansky, PhD, Claude Science Lead Engineer, and Araba Koomson, Account Executive.